**What is AI Fluency for Scientists, and is it worth it if I've never used AI? I run a wet lab and I'm short on time.**

AI Fluency for Scientists (beta) is a Claude Academy course built for working scientists in the life sciences, whether you work at the bench, computationally or in the clinic. It assumes no prior AI experience, so a newcomer from a wet lab is squarely in its audience. The course has 40 lessons and runs about 3 hours in total. Individual lessons take 2 to 7 minutes, which lets you fit them between experiments, and most are hands-on exercises that you do in Claude. Finishing the course does not earn a completion badge.